An IT administrator manages Claude Code on a company's Windows laptops. She keeps a centrally controlled configuration file on each machine and installs software through Microsoft's command-line package tool. She wants to know whether anything needs to move.

Claude Code 2.1.2 deprecated the Windows managed settings path and told administrators to migrate to a new one:

```
Deprecated: C:\ProgramData\ClaudeCode\managed-settings.json
Migrate to: C:\Program Files\ClaudeCode\managed-settings.json
```

The file name stays `managed-settings.json`; the parent folder changes from `ProgramData` to `Program Files`. The same release added support for Windows Package Manager (winget) installations, with automatic detection and update instructions. The winget install command for Claude Code is:

```powershell
winget install Anthropic.ClaudeCode
```